Moving a service from Azure to Google Cloud changes where it picks up its signed identity token: the Azure Instance Metadata Service (IMDS) in the first case, the Google Cloud metadata server in the second. A CI job on GitHub Actions gets one from that platform's OIDC endpoint, and a Kubernetes workload reads a projected service-account token. On most platforms, then, the token is already within reach. It is the JWT that Workload Identity Federation accepts as the input for authenticating to the Claude API.